**Q: I assumed a fraud-detection run in `anthropics/healthcare` errors out if it can't pop the dashboard open in a browser. Is that right?**

No. Anthropic's fraud-detection skill says not to fail the run if opening or serving fails. Showing the dashboard lets the user validate it visually. In Claude Code Desktop with the preview tool available, Claude is told to serve the run directory, `$FRAUD_OUT_DIR`, and open it in the side-pane preview:

```bash
npx serve "$FRAUD_OUT_DIR"
```

Otherwise Claude tries OS openers on `$FRAUD_OUT_DIR/index.html` in order, stopping at the first that works: `open`, `xdg-open`, `wslview`, `powershell.exe start`, then `cmd.exe /c start`. In a headless or non-interactive run (eval, CI, Cowork), the skill says to skip the step entirely and just report the path.